**For a quick experiment I don't want to click through permission prompts. Can my Python script say yes to whatever the Claude Managed Agents session is waiting on?**

It can, provided that the session has no custom tools and doesn't run in a self-hosted sandbox. Use this pattern only under those two conditions. When the session idles with the stop reason `requires_action`, `stop_reason.event_ids` lists the waiting calls, and you allow each one:

```python
with client.beta.sessions.events.stream(session.id) as stream:
    for event in stream:
        if event.type == "session.status_idle" and (stop_reason := event.stop_reason):
            match stop_reason.type:
                case "requires_action":
                    for event_id in stop_reason.event_ids:
                        client.beta.sessions.events.send(
                            session.id,
                            events=[
                                {
                                    "type": "user.tool_confirmation",
                                    "tool_use_id": event_id,
                                    "result": "allow",
                                },
                            ],
                        )
                case "end_turn":
                    break
```

The loop exits on `end_turn`. With async tools or open workflow runs, a call can wait while the session stays `running`, so answer those calls on arrival. Managed Agents is in beta.